**Diagnosing a failed RBAC Role lookup**

A request to fetch an RBAC (role-based access control) Role from the Claude API can fail with one of the general HTTP errors that any method may return, or with a code specific to the endpoint. For Get RBAC Role, a beta endpoint limited to Claude Enterprise organizations, the specific codes are `organization_type_not_supported`, `parent_organization_required` and `rbac_role_not_found`. A client finds them in the response body at `error.details.error_code`.